**Q: Which package do I install for MCP client credentials auth? TS and Python, please.**

Client credentials authentication, the machine-to-machine OAuth flow for MCP, is built into the official MCP SDKs, so you install the SDK for your language.

TypeScript:

```bash
npm install @modelcontextprotocol/client
```

Python:

```bash
pip install mcp
```

In TypeScript, the providers `ClientCredentialsProvider` (client secret) and `PrivateKeyJwtProvider` (JWT private key) are imported directly from `@modelcontextprotocol/client`. In Python, `ClientCredentialsOAuthProvider` and `PrivateKeyJWTOAuthProvider` come from `mcp.client.auth.extensions.client_credentials` inside the `mcp` package. Once configured, either SDK obtains and refreshes the access token for you.